**I treat `budget_tokens` as a hard ceiling on Claude Sonnet 4.6 and set it equal to `max_tokens`. Any problem with that?**

There are two. `budget_tokens` belongs to manual extended thinking (`thinking: {"type": "enabled", "budget_tokens": N}`), the Claude API's legacy thinking mechanism. First, the number is a target for how many tokens Claude spends thinking, not a strict cap. It also covers the full thinking, not the summary that the response returns, so the summary isn't what to measure against it.

Second, `budget_tokens` must be lower than `max_tokens`, which leaves room for the response. The exception is when you use interleaved thinking. For example, a budget of 10000 with `max_tokens` of 16000 meets the rule.

Claude Sonnet 4.6 accepts manual mode, but Claude 4.7 and later models return a 400 error for it.